# Design note: optional columns for Cowork telemetry

This note covers a table schema for events from Cowork's OpenTelemetry export, available on Team and Enterprise plans. Several attributes depend on the Claude Desktop version or on content capture, the organization setting that selects what content events carry. Their columns should accept nulls.

| Event | Attribute | Sent by Claude Desktop | Content capture condition |
| - | - | - | - |
| `api_request` | `cache_creation_5m_tokens`, `cache_creation_1h_tokens` | 3.1623.0 and later | |
| `tool_decision` | `permission_mode` | 3.1623.0 and later | |
| `tool_decision` | `classifier_category` | 3.1623.0 and later | Sent when `toolDetails` is included |
| `tool_decision` | `request_id` | 4.16336.0 and later | |
| `tool_decision` | `tool_parameters` | | Can be absent without `toolDetails` |

**Cache lifetimes.** The two columns hold the shares of `cache_creation_tokens` written with 5-minute and 1-hour lifetimes. A pair of zeros can mean that the API response didn't report the split, even with `cache_creation_tokens` above zero. Behind an LLM gateway, verify that each response's `usage` contains the `cache_creation` object.

**Permission mode.** The value reflects the mode at the start of the call's permission check: for example `"default"` (**Manually approve**), `"auto"` (**Automatically approve**, Cowork's name for Auto mode) or `"bypassPermissions"` (**Skip all approvals**).

**Classifier category.** When the Auto mode classifier blocks a call, this is the built-in rule that it names, such as `"data_exfiltration"`.

**Request ID.** It identifies the API request of the model response containing the tool call. Even a current app omits it when that response has no request ID or no model response contained the call.

**Tool parameters.** Store this as a JSON string. For MCP tools it includes `mcp_server_name` and `mcp_tool_name`, which disappear whenever the attribute is absent.